A fix to `system`, `tools` or the opening message is itself an edit in the eyes of the Claude API's preserved-thinking check, which matches each replayed thinking block against the prompt, tools and messages that came before it. The check applies on Claude Fable 5.2 and 5.1, Claude Mythos 5.2 and 5.1, Opus 5.5+, Sonnet 5.5+ and Claude Haiku 5.5. Conversations already in progress therefore keep those three values from their last successful request instead of adopting the corrected ones, with some exceptions.